The install finished without errors, yet the shell still can't find `ant`. A developer building a parking-garage monitoring service in Go compiled the Claude Platform command-line tool herself, since the toolchain was already on her machine.

Installing the `ant` CLI from source uses `go install` and needs Go 1.26.11 or later:

```bash
go install github.com/anthropics/anthropic-cli/v2/cmd/ant@latest
```

The binary lands in `$(go env GOPATH)/bin`. If that directory is absent from `PATH`, the shell has no way to locate the program, which matches her symptom. The fix is to append the directory:

```bash
export PATH="$PATH:$(go env GOPATH)/bin"
```

She can skip that line on machines where the directory is already in `PATH`. On a machine whose Go is older than 1.26.11, the source install's requirement isn't met, so Go needs upgrading first.